A yacht charter agency's itinerary agent reaches its database through PgBouncer, a connection pooler, running in transaction mode. The developer is moving self-hosted Claude Managed Agents to 0.20.0 and hopes to find one PgBouncer version that suits both the old release and the new one.

In transaction mode, neither side of 1.26 is safe for both. Release 0.20.0 needs PgBouncer 1.26 or later; otherwise agents' sessions can end permanently. The old release, however, can stall behind 1.26 or later. The same conflict applies to Azure's built-in PgBouncer.

The way out is to leave transaction mode before the upgrade, by either of two routes:

- **Direct connection:** the servers connect to the database itself.
- **Session mode:** PgBouncer stays, with its mode changed.

Requests can fail during the switch, so she should schedule it for a quiet time, when few customers are planning trips.